# Troubleshooting advisors in Claude Managed Agents

These entries cover the advisor in Claude Managed Agents (beta header `managed-agents-2026-04-01`): the `{"type": "advisor", "model": ...}` roster entry that lets a session's working model consult a more capable model mid-turn. Each consultation runs as its own short-lived thread.

## The advice arrives as `[{"type": "redacted"}]`

**Cause:** Anthropic's policy withholds this advisor model's output, so the delivery event carries placeholder blocks instead of text. The `agent.message` events on the advisor thread are placeholders too, so they cannot supply the missing text.

**What to do:** Confirm the consultation from its structure, which redaction leaves visible. You can still see the advisor thread, its status transitions, its timing and its usage. In the Python SDK, take `thread_id` from the `session.thread_created` event whose `agent_name` is `anthropic.advisor`:

```python
BETAS = ["managed-agents-2026-04-01"]
thread = client.beta.sessions.threads.retrieve(thread_id, session_id=session.id, betas=BETAS)
print(thread.agent.type, thread.status, thread.usage.input_tokens, thread.usage.output_tokens)
```

A completed consultation has status `terminated` and an `agent.type` of `advisor`.

## A specialist never consults the advisor

**Cause:** This is the designed behavior. In a session with both specialists and an advisor, consulting belongs to the primary thread alone. The specialists that a coordinator spawns have no advisor of their own.

**What to do:** Have the coordinator, on the primary thread, handle the decisions that need the stronger model.

## A running session ignores the new advisor model

**Cause:** The advisor is fixed at the moment a session is created. Editing the advisor entry on the agent does not reach sessions already in progress.

**What to do:** Create a new session after the change.